**Developer onboarding cut from a week to a day**

A week of developer onboarding shrank to a single day at Money Forward, and the existing team gained too. Members who once left their own work to help newcomers get environments running were spared what one engineer called "countless hours." That engineer credited the agentic capability of Claude Code and called the difference in developer experience "profound." The account comes from Staff Engineer Aaron Li, quoted in Anthropic's case study.